**Who the Grasshopper Bank MCP server is for**

The Grasshopper Bank MCP server, a connector that links Claude to banking data, is described in its Claude marketplace listing as "Purpose-built for Grasshopper Bank customers". Its intended users are therefore people who bank with Grasshopper Bank. For them, the listing says, the connector brings banking data into Claude workflows, and they do not have to switch tools to work with it.